**Selecting a model outside your subscription plan in Claude Code**

Each Claude subscription plan includes certain models, and claude.com/pricing lists them plan by plan. When a Claude Code user picks a model that their active plan leaves out, Claude Code reports an error. A Pro subscriber whose plan doesn't cover the chosen Opus model sees `Claude Opus is not available with the Claude Pro plan`. The way forward is the `/model` command, used to switch to a model the subscription covers. Someone who has just moved to a higher plan should sign in again with `/logout` followed by `/login`.